**What can I do with workspace members through the Claude API?**

The Claude API's organization Workspace Members resource offers five operations: List Workspace Members, Create Workspace Member, Get Workspace Member, Update Workspace Member and Delete Workspace Member. Every one of them lives under the path `/v1/organizations/workspaces/{workspace_id}/members`, where `{workspace_id}` is the ID of the Workspace. List and Create act on that path directly. Get, Update and Delete add `/{user_id}`, the ID of the User, to the end.

```
GET    /v1/organizations/workspaces/{workspace_id}/members
POST   /v1/organizations/workspaces/{workspace_id}/members
GET    /v1/organizations/workspaces/{workspace_id}/members/{user_id}
POST   /v1/organizations/workspaces/{workspace_id}/members/{user_id}
DELETE /v1/organizations/workspaces/{workspace_id}/members/{user_id}
```

In order, those lines are List, Create, Get, Update and Delete.